**Non-breaking changes in the Anthropic Terraform provider's REVIEW.md**

REVIEW.md of the Anthropic Terraform provider lists changes that are not breaking. Additions qualify, whether a resource, data source, optional argument, computed attribute or accepted value. So do widened validation, required made optional, replacement relaxed to an update, a deprecation that keeps the behaviour, behaviour reachable only through something new, and a fix for what failed for everyone. One distinction applies to that last item: a fix that only moves the error earlier is handled under the file's first allowed case, an error moved from apply to plan.